`workspace` is the IAM resource type for Claude Platform on AWS, and its ARN (Amazon Resource Name) has this format:

```text
arn:aws:aws-external-anthropic:{region}:{account-id}:workspace/{workspace-id}
```

The `{region}` field is never left blank: it holds the region to which the workspace is bound. The `{workspace-id}` segment is the tagged workspace ID, which starts with `wrkspc_` and is identical to the value sent in the `anthropic-workspace-id` header.